A data scientist keeps a small script in her project's Claude Code settings that logs each shell command before it runs. After she installed a mod that returns cached results for repeated queries, some commands disappeared from her log.

The cause is hook order. A mod is a plugin that runs code inside Claude Code, and it can answer a tool call itself. Her script is a `PreToolUse` hook, which fires before a tool runs. `PreToolUse` hooks from settings files other than managed settings, and those from plugins, run after the last mod. When a mod answers the call, the tool never runs, and those hooks don't run either, so nothing reaches her log.

A `PreToolUse` hook in managed settings is ordered differently: it runs before any mod's `tool.call` hook. To see those calls ahead of the mod, she would ask her administrator to deploy the hook there.